A résumé feedback site returns the ID of each uploaded résumé to the browser. When the job seeker asks a follow-up question, the browser sends that ID back, and the server drops it straight into the request to Claude.

This design is unsafe with the Claude Files API. Files are scoped to the workspace and not to an end user, so the site's API key can read every résumé uploaded there. A visitor who supplies another person's `file_id` would get to read content that someone else uploaded. An application should never accept `file_id` values from end users or other untrusted sources.

The fix is to treat file IDs as server-side references. The site records in its own database which account owns which `file_id`. On a follow-up question, the server looks up the signed-in user's file in that mapping and uses the ID it finds in the Messages request.